Last month a caching bug in a real-estate listing writer swapped two agencies' records. Nothing was misbilled, but the team wants that outcome to be impossible, since each agency pays for its own Claude calls.

Linked billing, in the Claude Platform OAuth beta, has a setting for this. The Claude Console labels it **Disable operator-only tokenless authentication**, and the API calls it `disable_operator_only_auth`. By default, the operator service account can bill any linked customer just by naming their user profile. With the setting on, only a customer's own OAuth access token can bill them, so code that names the wrong user profile can't charge the wrong agency.

The team should turn it on only after every agency's requests use that agency's access token. From then on, all customer-billed requests depend on token refreshes continuing to succeed.